Desktop Commander, a Claude extension with full terminal control, lists seven tools for processes and sessions on the local machine: `start_process`, `read_process_output`, `interact_with_process`, `force_terminate`, `list_sessions`, `list_processes` and `kill_process`. Going by their names, they start a process, read its output, interact with it, force termination, list sessions and processes, and kill a process.